`storeTokens` is the call that the Zoom plugin's Express.js OAuth example, in Anthropic's knowledge-work-plugins repository, makes once the authorization code has been exchanged successfully. Keyed by the user's ID, it saves three values securely in a database: the access token, the refresh token and `expiresAt`, an absolute expiry time computed from Zoom's `expires_in`. The route then redirects the user to `/dashboard`.

```javascript
const { access_token, refresh_token, expires_in } = tokenResponse.data;

// Store tokens securely (database)
await storeTokens(req.user.id, {
  accessToken: access_token,
  refreshToken: refresh_token,
  expiresAt: Date.now() + (expires_in * 1000)
});

res.redirect('/dashboard');
```